# Code review: a subagent watcher for Claude Managed Agents

The submitted function follows a child thread with the Anthropic Python SDK (`anthropic>=0.118.0`, beta header `managed-agents-2026-04-01`):

```python
parts = []

def watch_child(thread_id):
    with client.beta.sessions.threads.events.stream(
        thread_id, session_id=session.id,
        event_deltas=["agent.message"], betas=BETAS,
    ) as s:
        for ev in s:
            if ev.type == "event_delta":
                parts.append(ev.delta.content.text)
```

**1. The joined deltas are treated as the result.** Deltas are best-effort and can stop under load. The buffered `agent.message` that follows holds the full content and is the record.

**2. State is shared across streams.** Use `accumulate_managed_agents_event`, one accumulator per connection. It folds `event_start`, `event_delta` and the buffered event into one snapshot and replaces the preview when the record arrives.

**3. There is no exit.** Break on `session.thread_status_idle`, emitted when the child's turn finishes, and on `session.thread_status_terminated`.

Revised:

```python
from anthropic.lib.sessions import accumulate_managed_agents_event

def watch_child(thread_id, agent_name):
    snapshot = None
    with client.beta.sessions.threads.events.stream(
        thread_id, session_id=session.id,
        event_deltas=["agent.message"], betas=BETAS,
    ) as s:
        for ev in s:
            if ev.type in ("event_start", "event_delta", "agent.message"):
                if ev.type == "event_delta":
                    print(ev.delta.content.text, end="", flush=True)
                elif ev.type == "agent.message":
                    had_preview = bool(snapshot and snapshot.id == ev.id)
                    print(f"\n{agent_name}: preview seen={had_preview}")
                snapshot = accumulate_managed_agents_event(snapshot, ev)
            elif ev.type in ("session.thread_status_idle",
                             "session.thread_status_terminated"):
                break
```

The id comparison matters because every delta for a message can be shed. The snapshot then still holds the earlier message and isn't a preview of the new one.

**4. Run it in the background.** The session-level stream, which shows the coordinator, should launch one watcher per `session.thread_created` event, using the two fields that event carries:

```python
threading.Thread(
    target=watch_child,
    args=(ev.session_thread_id, ev.agent_name),
    daemon=True,
).start()
```